Staff costs at a small dental practice had climbed over several months, and the practice owner could not tell whether the rise came from a few employees or from particular kinds of pay.

The `analyze-payroll-cost` skill, part of the "[Retiring] Intuit QuickBooks" plugin in the Claude marketplace, addresses that question. It analyzes QuickBooks Payroll cost, changes in payroll spend, top-paid employees and pay item drivers, meaning the pay items behind the total. It also covers practical payroll cost-control ideas. The analysis draws on connected data such as payroll run, employee, payslip and paycheck data.

The owner should note that the connector is retiring: it leaves the directory on Dec 22, 2026 and stops working in January 2027. Payroll details remain available through it until it retires.